"Where do I actually type, and how do I step in if one piece goes off course?" asked an operations analyst opening her first new Claude project on her company's Enterprise plan.

She types in the coordinator. In the redesigned Claude projects, in beta on Team and Enterprise plans, every new project has a main chat by that name. The member describes the work there, and Claude helps manage it and guide it to completion by creating threads, which are the separate strands in which the pieces of work run.

The analyst has two ways to stay involved. She can remain in the coordinator and follow progress from that chat, or she can open any individual thread and direct its details herself. If one piece needs a correction, she opens the thread that holds it.